You think a Claude Enterprise MCP tunnel may have been compromised, and your first idea is to remove it. Normal removal is the wrong procedure in that case, and the one to use is responding to a compromised MCP tunnel. Whole-tunnel removal is also wrong when some other cluster or host must keep serving the tunnel, because it is permanent. That situation calls for removing one cluster or host.